`.withResponse()` in the TypeScript SDK is a raw-response accessor: it lets code read headers on a Claude API response, including `anthropic-organization-id` and `anthropic-workspace-id`. Its counterparts are `with_raw_response` in Python, `.with_response()` in Rust, `.withRawResponse()` in Java, `WithRawResponse` in C#, `option.WithResponseInto()` in Go and `->raw` in PHP. Ruby is the single exception among the SDKs and reads response headers through middleware.